Arturo Chua is an organization admin who wants to change whether his colleagues can share their cloud sessions from Claude Code on the web. He opens the Claude Code admin page where he remembers the control being, and it isn't there.

The control moved in the Claude Code 2.1.273 release. The admin setting called "Share cloud sessions" was changed to live under Data and privacy, leaving the Claude Code page. The move also widened who can manage it: Data and privacy admins can now handle the setting too. Arturo finds "Share cloud sessions" under Data and privacy, and if his colleague Grace holds the Data and privacy admin role, she can adjust it as well.